A logged warning, and a Code session with no limit on reads outside its working directories, can result when Claude Desktop fails to install its current Claude Code engine and the session runs a leftover engine older than v2.1.257. Only sessions on Claude Code v2.1.257 or newer enforce the block, and the setting itself needs Claude Desktop 1.46388.1 or newer. That setting is `blockReadsOutsideWorkingDirectories`.